A backup model may answer without the schema that the original Claude API request specified, and its entry is the place to look. Under `server-side-fallback-2026-06-01`, an entry that supplies `output_config` but omits `format` has dropped the schema. Under `server-side-fallback-2026-07-01`, dropping it takes an explicit `null`, on either `format` or the whole `output_config`. If the entry does neither, the structured outputs format follows the request into the attempt that `fallbacks` starts in the server-side fallback beta.